Every laptop in Priya's pilot group signed in to Claude Desktop on 3P successfully, so she was ready to approve the rollout to a logistics company's dispatchers. Then one tester mentioned that a browser tab had opened during sign-in, although the plan called for the operating system's own account picker.

Priya had enabled `"browserFallback": true` in `inferenceIdpOidc` from day one. With that setting (Claude Desktop 19.28495.1 or later), the app switches to the browser when the OS identity broker, the built-in Microsoft sign-in component on Windows and macOS, is missing, reports a fault, or can't use the `issuer`. A sign-in that falls back hides the broker fault, so her pilot proved little.

The correct order is to test brokered sign-in with the fallback off, keeping `inferenceIdpAuthFlow` set to `broker`, and to turn `browserFallback` on only after the broker works.